**A policy denial ending in `Cloud sessions use your claude.ai login.`**

`Cloud sessions use your claude.ai login.` closes one form of Claude Code's cloud-session policy denial, printed from v2.1.296. When the denial ends that way and names a credential the session is using, such as `ANTHROPIC_API_KEY`, it tells you whose policy was consulted: Claude Code checked the organization that issued that credential. This may not be the organization your claude.ai login belongs to.